As a property-viewing scheduler for estate agents grows, its main loop fills up with checks for which action the model requested. The developer wants that logic in one place, along with a sensible answer for a name the code doesn't know.

An agentic loop on the Claude API can hand each call to a dispatcher function. The `tool_use` block in a response carries the tool's name and input, and the dispatcher branches on the name. This Python example for the Anthropic SDK uses hardcoded results:

```python
def run_tool(name, tool_input):
    if name == "create_calendar_event":
        return {
            "event_id": "evt_123",
            "status": "created",
            "title": tool_input["title"],
        }
    if name == "list_calendar_events":
        return {
            "events": [{"title": "Existing meeting", "start": "14:00", "end": "15:00"}]
        }
    return {"error": f"Unknown tool: {name}"}
```

The loop calls `run_tool(block.name, block.input)` for each `tool_use` block. An unrecognized name yields an error dict, which is returned to Claude like any other result.